**Q: If `low` effort works fine on one Claude model, I can expect a similar small hit on the others, can't I?**

You can't assume that, since the accuracy lost at `low` differs sharply by model. Anthropic ran an internal defect-search benchmark with 10 runs per setting. Claude Opus 5.5 scored 34 points lower at `low` than at `medium`, for about a fifth of the cost. Claude Fable 5.2 scored 4.3 points lower at `low` than at `high`, for 37% less.

The baselines differ: `medium` for Opus 5.5 and `high` for Fable 5.2, which are each model's default on the Messages API. Whenever you change models, test the `effort` levels again on your own workload.